**Tried to raise the cap on a budgeted Claude Managed Agents session and the change was rejected, though my new amount is far above what it has spent. What else could block it?**

Check whether the session has used a model with no list price. Budgets are measured at public list rates, and unpriced models can't be budgeted. If a running budgeted session's usage comes to include such a model, changing the budget is rejected, and you must remove the budget to resume. That removal can't be reversed.

The same restriction applies at creation. A budgeted create returns a 400 when the agent uses an unpriced model, or when any agent on its multiagent roster does, including the advisor's model.